A `null` in `settings` is ambiguous when a Claude Enterprise organization retrieves its default Claude Code managed settings from the beta endpoint `GET /v1/organizations/claude_code/managed_settings/rbac_group_default`. Perhaps no defaults are set, or perhaps the stored document has become unreadable. One neighboring field settles it by being `null` in the first case and holding a date-time in the second, and that field is `updated_at`.